You can confirm that your files are headed for the right Claude API workspace before approving them. In an interactive terminal, the plan lists the target first and then waits for an answer:

```text
Resources will be created with
  credentials   API key (ANTHROPIC_API_KEY)
  host          api.anthropic.com
  organization  1b0c2a4d-6c1f-4f0e-9a57-2e8d1c3b4a5f
  workspace     wrkspc_01JwQvzr7rXLA5AGx3HKfFUJ
```

Each file then appears with a create or an update. To inspect new fields or per-field diffs, answer `d` rather than `y` or `n`. This approval step belongs to `ant apply`, in `ant` CLI 1.30.0 or later.